**Q: My app is listed on Zapier, but it may not have the exact action I need. Am I right that build-connector won't count that as a match?**

Correct. The build-connector skill in Anthropic's small-business plugin treats an app that is on Zapier but lacks the specific action the scope needs as not a match. Claude says why, plainly, and continues with the skill's `discovery.md` file, section 3. Actions are picked from the approved scope, not from the app page: the one search or read action and the fewest write actions that deliver exactly what was defined, with everything else ignored. Claude also checks each action's fields before promising anything. If the scope needs a field the action doesn't return, that deviation is surfaced before building.